Who was invited to a Claude organization, and with what access? The Compliance API activity feed at GET `/v1/compliance/activities` answers this in the activity logged when an invite goes out. The recipient's address is in `invited_email`, the role granted on joining is in `invited_role`, and the role-based access control (RBAC) groups the invitee will join are listed by ID in `invited_rbac_group_ids`. An `invited_seat_tier` field is defined as well. Any of the four can be missing or null. The activity that carries them has the type `org_user_invite_sent`.